A colleague has left the events company where Marcus works, and Marcus inherits a Claude Tag setup. He wants to see which service logins it holds and hopes to copy one of the secrets for another project.

He can do the first but not the second. In Anthropic's beta organization API, the setup is a Bundle and the logins are its credentials, read through two endpoints:

```
GET /v1/organizations/claude_tag/bundles/{bundle_id}/credentials
GET /v1/organizations/claude_tag/bundles/{bundle_id}/credentials/{credential_id}
```

List Bundle Credentials, the first, lists the credentials the Bundle holds, newest first by `created_at`, so the latest additions are at the top. Get Bundle Credential, the second, returns one credential of the Bundle. Neither endpoint returns a secret, so Marcus has to obtain the value from somewhere else.